**`claude_code.safety_event` and `mcp_server.name` in OpenTelemetry**

`claude_code.safety_event` was an OpenTelemetry event that Claude Code stopped sending in version 2.1.312, released October 27, 2026. `mcp_server.name`, the OpenTelemetry field for an MCP server's name, changed in the same release. It began reporting the real name, instead of `custom`, for fixed-URL remote MCP servers declared by plugins from the official Anthropic marketplace.